**The `refresh` object in an `mcp_oauth` credential response**

The `refresh` object describes how an OAuth access token is renewed for an `mcp_oauth` credential in a Managed Agents vault (Claude API, beta). It sits inside `auth` and is present if the credential supports token refresh. Its fields are `client_id`, the OAuth client ID used when refreshing, `token_endpoint`, the URL used to refresh the access token, and `token_endpoint_auth`, the client authentication method. `resource`, an OAuth resource indicator, and `scope`, the OAuth scope for the refresh request, are optional. The refresh token is not returned.